A lawyer for a corporate group with several subsidiaries must write to a supplier, but it is not obvious which subsidiary should send the letter or whose desk it will reach.

The parties question in the demand-intake skill, from the litigation-legal plugin of Anthropic's claude-for-legal repository, draws out both points. It captures the sender, including the specific entity if the company is multi-entity. It captures the recipient's name, entity and address. Separately, it asks for the recipient audience, meaning who actually reads the letter: the GC, the CEO, an individual or in-house legal.

It then records the relationship as one of these values:

```
customer | vendor | ex-employee | competitor | third-party | other
```

The supplier would be a `vendor`. The skill names the actual audience among the questions that a careless letter skips.